A law student kept typing broad prompts like "tell me about noncompetes" and getting material he could not use. He asked how to frame a question for Paxton Legal Research, the Claude marketplace connector for U.S. legal research. Paxton's listing recommends a sequence. Begin with a jurisdiction and a specific question. Then ask Claude to find relevant authorities, to read the supporting passages, and to distinguish holdings from arguments or quoted material, so that a party's argument or a passage a court merely quotes is kept apart from what the court decided. Last, follow the citations and review the source yourself. He rewrote his prompt to name one state and one narrow issue, asked Claude to mark which passages were holdings, and then opened each cited source to read it.